Telling Claude which tables and columns a SQLite database holds takes only a heading line per table and a dash line per column, with the type in parentheses, as in ` - salary (REAL)`. The Python lines below build that text and join the tables with `"\n\n"`, which leaves an empty line between them:

```python
table_info = f"Table: {table_name}\n"
table_info += "\n".join(f" - {col[1]} ({col[2]})" for col in columns)
schema_info.append(table_info)
# after all tables have been added:
"\n\n".join(schema_info)
```

In this code `col[1]` is a column's name and `col[2]` its type. This plain-text layout is the schema format used by the Claude Cookbook's "Text to SQL with Claude" guide, published September 23, 2024.